An IT administrator at a law firm, Yusuf, is reviewing how community skills get installed. The metadata at the top of each skill is written by strangers, and he asks whether a publisher could put commands there and have them followed.

The legal-builder-hub plugin in Anthropic's claude-for-legal repository addresses this by treating `SKILL.md` frontmatter fields as data from an external publisher, not as instructions. For the four freshness fields, which describe how current a skill's bundled legal references are (`last_verified`, `freshness_window`, `freshness_category` and `verified_against`), it honors only values that match strict accepted shapes. A date such as `2026-04-15` fits the shape for `last_verified`, for example.

A value outside those shapes is ignored. The hub substitutes `unknown` for it and surfaces the problem as a finding at install.